Fewer tiers to keep track of was how Anthropic described the simplified Claude API tier structure that it announced on June 26, 2026. The number of usage tiers for API accounts went down to three, alongside an increase in rate limits. Those three tiers were named Start, Build, and Scale.